**`DefaultConfig` and `Configs` on `BetaMCPToolsetParam` (Go)**

`DefaultConfig` and `Configs` control which MCP tools are enabled when the beta MCP Connector is used from the Anthropic Go SDK. Setting `Enabled` to false in `DefaultConfig` puts the toolset in allowlist mode. `Configs` is a map keyed by tool name, and an entry with `Enabled` true turns that one tool on.

```go
{OfMCPToolset: &anthropic.BetaMCPToolsetParam{
    MCPServerName: "my-server",
    DefaultConfig: anthropic.BetaMCPToolDefaultConfigParam{Enabled: anthropic.Bool(false)},
    Configs:       map[string]anthropic.BetaMCPToolConfigParam{"search_tickets": {Enabled: anthropic.Bool(true)}},
}},
```